# Decision guide: your own function or an Anthropic-run tool, seen from the bill

A developer building a travel assistant on the Claude API can supply live information in two ways. A client tool, such as a `get_weather` function, runs in the developer's application. A server tool, such as `web_search`, runs on Anthropic's infrastructure. The two are billed differently.

| Cost component | Client tool | Server tool |
| :-- | :-- | :-- |
| All input tokens sent to the model, including the `tools` parameter | Charged | Charged |
| Output tokens generated | Charged | Charged |
| Additional usage-based pricing | Does not apply | Can apply |

**If you write the function yourself,** the request is priced the same way as any other Claude API request. The bill is made of tokens. The tool's definition is not free, because the contents of `tools` count as input, but no usage-based tool charge is added.

**If you use a server tool,** plan for a possible third component. Server-side tools can incur extra charges that depend on their specific usage. Web search, for instance, charges per search performed. Only some server tools add such charges, and the rates are specific to the tool: the web search tool and the code execution tool each have their own. Check the rate for the tool you intend to use rather than borrowing a figure from another one.

**For either choice,** the response reports input and output token counts in its `usage` metrics, exactly as a request without tools does. Apply the current per-model token prices to those counts. For a travel assistant that relies on `web_search`, add the per-search charges on top of the token cost.